`--force` on the `ant beta:environments:work stop` command marks a self-hosted Claude Managed Agents work item (beta) `stopped` immediately, without waiting for the worker to confirm. The request-level form is `force: true`. Python writes `force=True`, C# `Force = true`, Java and Rust `.force(true)`, and Go `BetaSelfHostedWorkStopRequest: anthropic.BetaSelfHostedWorkStopRequestParam{Force: anthropic.Bool(true)}`. In-flight tool calls end no earlier than with a normal stop, because the worker still finds out on its next heartbeat.